`<classification_analysis>` is the first of two response blocks in the improved support-ticket prompt on Anthropic's coding solutions page (claude.com/solutions/coding). Inside it, the prompt asks for quotes of the most relevant parts of the ticket, a note on how each category relates to the ticket, arguments for and against each category, and a ranking of the top 3 most likely categories. The answer comes afterward, in this block:

```
<classification>
<category>Your chosen category goes here</category>
<reasoning>A concise summary of your reasoning for choosing this category</reasoning>
</classification>
```